Monday is the kickoff, and Ingrid, a tech lead at a utility-billing vendor, needs one concrete first step toward working with Claude across development. She doesn't want to pick something that turns out to depend on three other changes.

Claude Academy's AI-native SDLC (software development lifecycle) playbook is built from modular units called plays, and six of them have no prerequisites:

- Plan: Capture as intent.md
- Build: Claude Code plan mode as the default starting point
- Build: The CLAUDE.md
- Build: Skills as institutional knowledge
- Test: Give Claude a feedback loop
- Deploy: Hooks as approval gates

These six form the top row of the playbook's dependency graph, and any of them can be a first play. None comes from the Design or Maintain stage. Since Ingrid's team loses the most time to unwritten conventions, "The CLAUDE.md" suits her kickoff.